**Returning documents and search results through Anthropic's TypeScript SDK**

Placing a document inside a tool result became supported in Anthropic's TypeScript SDK on 2025-09-10, through release 0.62.0, which also added the `web_fetch_20250910` tool. A content block type for search results had come roughly two months before that. Release 0.56.0 of `anthropic-sdk-typescript`, dated 2025-07-03, added it under the name Search Result Content Blocks.